**I'm the IT administrator for a small district. What do I actually have to do to get Claude for Teachers running for us?**

Setup for Anthropic's Claude for Teachers runs through a school or district administrator and has three parts. The administrator gets verified, accepts the K-12 terms and the student data privacy agreement, and then connects the organization's email domain and single sign-on. After that, educators and school staff get free access, and the school or district administrators manage the accounts. This route has been open to U.S. K-12 schools and districts since August 28, 2026.